A cleanup script for Claude Managed Agents (beta) has to treat two groups of resources differently. One group disappears along with the session, so the script should download whatever is worth keeping before deletion; these are the files a session produces. The other group remains after the session is deleted and needs its own delete step; it consists of uploaded files, memory stores, and vaults.